**Q: Is Claude for Foundation Models basically an Anthropic Swift SDK with an Apple-flavored wrapper? I expected every Messages API option to be in there.**

That expectation doesn't match the design. Claude for Foundation Models (beta) is not a general-purpose Messages API client. It conforms Claude to the `LanguageModel` protocol in Apple's Foundation Models framework, and Apple's provider protocol sets the ceiling. When that protocol can express a Messages API capability, the Swift package surfaces it; streaming, guided generation and tool calling all work through `LanguageModelSession`. When the protocol has no representation for a feature, the package leaves it out. Stop sequences and token counting are two examples. Its public surface is the provider conformance plus the types that configure and report on it, such as `ClaudeLanguageModel` and `AuthMode`. For direct Messages API access in another language, use Anthropic's Client SDKs.